Because the work feels done at submission, organizations drop the obligations that follow an award, and this failure is said to be more common than losing the bid in the first place. Missing a grant report can cost the next award, and in some cases the current award is clawed back. These claims come from Anthropic's small-business plugin, in the gotchas file for its grant-rfp-writer skill.